**Common Anti-Patterns to Flag in cookbook-audit**

The cookbook-audit skill in Anthropic's claude-cookbooks repository includes a list headed "Common Anti-Patterns to Flag". It tells Claude to watch for problems in four areas of a notebook under review: the introduction, the setup, the code presentation, and the conclusion. Each area lists the patterns to flag, followed by the preferred alternative. For detailed good and bad examples, the skill directs Claude to the file `style_guide.md`.